**Q: I figured a skill like tax-prep just dumps its results into a markdown file unless you ask otherwise. Is that how it works?**

That is the one default it rules out. In Anthropic's small-business plugin, the tax-prep skill tells Claude to deliver the accountant packet according to the owner's stored output preference and never to default to a markdown file. Claude finds the setting by checking `Output preference` in the `## Business context` block. The behavior comes from a shared style guide rule, which the skill references at `../../shared/artifact-style.md`. Markdown is still available when the owner's stored preference is md, but the default format is a visual artifact, an HTML page in the house style.